**Q: So if proposals are turned off in openshell-policy, an agent that keeps asking for more network access gets shut down on its third try?**

That's right with the default settings and the reviewer running. In this claude-quickstarts reference, the reviewer, which answers agents' proposed rules, stops sessions itself through the same path as `agentpolicy stop`. The `breaker` setting in `agentpolicy.yaml` trips after `max_rejections` rejected proposals, 3 by default, counted since the session was last resumed. With proposals off every proposal is a rejection, so the third one stops the session. The breaker also trips at the first decision carrying a code listed in `stop_on`, which by default is `suspicious`, the Claude reviewer's code.